**Two Kinds of Trouble in Anthropic's Analytics Skill Template: A Comparison**

The warehouse skill template printed in the appendix of "How Anthropic enables self-service data analytics with Claude" (Anthropic, June 3, 2026) is a fill-in outline of instructions for an analytics agent. Its final part, "PART 3: DATA REFERENCES & RESOURCES," holds two sections, Knowledge Base Navigation and a Troubleshooting Guide. The Troubleshooting Guide has two headings, and they address different problems.

| | "When Information Is Missing" | "Field Naming Gotchas" |
|---|---|---|
| Problem addressed | Something the agent needs is absent, blocked, stale or unrecognized | The agent faces similar-looking fields, tables or sources |
| Cases named | Missing tables, access denied, outdated docs, unknown enum values | Field versions, similarly named tables, competing sources for the headline metric |
| Content to be written | What the agent should do in each case | Hard-won one-line rules |
| Size in the template | One placeholder line | Three placeholders, plus a note for about a dozen more |

Under "When Information Is Missing," the four cases share one bracketed line that ends in "what to do," and no actual responses are published.

"Field Naming Gotchas" spells out three kinds of rule. One settles which version of a field to use, and its placeholder example reads:

```markdown
- Use `[field_x_v2]` NOT `[field_x]`
```

A second covers two tables with similar names that report the same metric at different grains, meaning different levels of detail, and states which table to use. The third identifies which of two plausible sources is canonical for the headline metric. The list ends with the placeholder "[… a dozen more hard-won one-liners …]".